A laundromat chain lets its agent credit customers' wash cards through a function that the developer wrote. The developer skipped a maximum-amount check, believing the agent's container would contain any mistake.

In Claude Managed Agents (beta), that function is a custom tool, and a custom tool runs in your application rather than in the sandbox. Your code is what limits it. The deployment's security settings do not secure custom tools.

The tool's permission policy can be a second limit, on one condition: your code has to act on each call's outcome. If the application issues the credit no matter what the outcome was, the policy limits nothing.

The developer adds the maximum-amount check to the function and makes the application read each call's outcome before crediting a card.